**If we adopt `ant apply` for Claude Managed Agents, what is left for our TypeScript code to do?**

Your code runs the sessions. The recommended workflow splits the work in two. The control plane is creating and updating agents and environments, and the `ant` CLI owns it: you keep the definitions as version-controlled files and sync them with `ant apply`. The data plane is starting sessions with the stored agent ID, and your application owns that:

```typescript
const session = await client.beta.sessions.create({
  agent: storedAgentId,
  environment_id: storedEnvironmentId,
});
```

In this snippet the two variables hold IDs of resources that already exist. Under this split, changing an agent's definition is a file edit followed by `ant apply`, and your request handlers contain no `client.beta.agents.create` call.